**Question:** How do I define the advisor tool in a Claude API request? With web search I only needed a type and a name.

**Answer:** The advisor needs one more required field, `model`. In the beta Messages API (POST `/v1/messages`), the definition has `type: "advisor_20260301"`, `name: "advisor"` and `model`. The name is how the model calls the tool and how it appears in `tool_use` blocks.

```json
{
  "type": "advisor_20260301",
  "name": "advisor",
  "model": "<model ID>"
}
```

Replace the placeholder with a real model ID. Seven optional fields are also accepted: `allowed_callers`, `cache_control`, `caching`, `defer_loading`, `max_tokens`, `max_uses` and `strict`. Note that `caching` and `cache_control` are separate fields, and that `max_tokens` has a minimum of 1024.